Marcus, an engineering director, opens his organization's usage analytics to prepare a quarterly review and finds the Claude Code history gone. Before reporting a bug, he asks an administrator whether somebody cleared it.

The administrator can look in the Claude Compliance API activity feed for `claude_code_usage_data_deleted`. This activity records that all of the organization's Claude Code usage data was deleted from its usage analytics:

```
GET /v1/compliance/activities?activity_types[]=claude_code_usage_data_deleted
```

A matching record has a required `actor`, which shows who performed the deletion. Its optional fields are `id`, `created_at`, `organization_id` and `organization_uuid`, and the last two can be null. The administrator should page until `has_more` is `false` before concluding that no record exists, because a page can hold fewer than `limit` activities while more remain.